**Q: I'm writing a prompt for Claude to sort tweets into "Positive" or "Negative". Seems like an easy task, honestly. Is there anything that could trip it up?**

Sarcasm is the challenge to plan for. Take the tweet "Yeah, sure, that was the best movie I've seen since 'Plan 9 from Outer Space'". On the surface it reads as praise. It is actually sarcastic and negative, because Plan 9 is a famously terrible film, so the correct label is "Negative".

To handle this, add examples to your prompt: sample tweets paired with the correct label. A useful set includes a straightforward case, such as "Great game tonight!" labeled "Positive", and a sarcastic tweet labeled "Negative". The sarcastic pair shows Claude how to respond when the literal wording and the real sentiment point in opposite directions.